**My system prompt tells Claude to obey only me. Doesn't that settle the problem of hostile webpages?**

It doesn't. The browser use tool (`browser_toolset_20260801`) has Claude read and act on the open web, where any page can hold text written to manipulate it. That attack is called prompt injection. On the models that support the tool, such as `claude-opus-5-5` and `claude-sonnet-5-5`, Claude sometimes follows instructions found in page content even when they conflict with yours, and such text can divert it from the task.

Plan for the case where an injection succeeds. Keep Claude isolated from sensitive data and sensitive actions, which limits what the injected instructions can reach.